A legal operations manager set up the team's regulatory tooling months ago. Reports never mention settings, and he wants to know whether that silence means all is well and where the routing details come from.

The gap-surfacer skill in the regulatory-legal plugin of Anthropic's claude-for-legal repository reads gap-response owners and the escalation path from one file:

```
~/.claude/plugins/config/claude-for-legal/regulatory-legal/CLAUDE.md
```

Claude is told to raise configuration only when a value it needs is empty or still reads `[PLACEHOLDER]`. In that case it appends a note to the output explaining what is missing and how to fill it in. Otherwise the instruction is short: "Say nothing about config when the values are populated." A report with no configuration note is therefore what the skill intends once the needed values are filled. To review or change them, he can open that CLAUDE.md file.